An agent that refactors local code has no need to search the web or read URLs. In Claude Managed Agents you express that as a broad rule plus two exceptions on the built-in toolset `agent_toolset_20260401`: everything on by default, and the two web tools off by name. The broad rule goes in `default_config`, while the exceptions for `web_fetch` and `web_search` go in `configs`.

```json
{
  "tools": [
    {
      "type": "agent_toolset_20260401",
      "default_config": { "enabled": true, "permission_policy": { "type": "auto" } },
      "configs": [
        { "name": "web_fetch", "enabled": false },
        { "name": "web_search", "enabled": false }
      ]
    }
  ]
}
```